When someone replaces a Bundle credential's secret by hand in claude.ai, an integration that saved the credential's ID will find that the ID no longer resolves. The Claude Tag API (beta, available only to Claude Enterprise organizations) responds to it with `404`. A cleanup job sees the same status when it deletes a resource twice: the repeated `DELETE` finds nothing left to remove and returns `404`.